Under `tool_choice` `{"type": "auto"}`, Claude decides whether to use a tool, so a Claude API response may arrive with no tool call in it. This matters when `auto` takes the place of a forced value (`any` or `tool`), as it must on models such as Claude Fable 5.1 or Claude Opus 5.5 that return a 400 for forcing. The application then takes on three jobs: put the expectation in the prompt, for instance "Use the get_weather tool to answer"; inspect the response for a tool call; and retry the request if none was made.